Memory stores work with Claude Managed Agents self-hosted sandboxes (beta), and `memory_store` is the only session resource type those sandboxes support. Anthropic stores the memory stores; your worker downloads them when it claims a session, and the sandbox holds a copy for that session. Using them involves three areas of work on your side: preparing the host, configuring sync, and handling read-only stores and conflicts.